Baseline scores stay out of the decision about which eval cases are used for tuning a Claude API application and which are held out. Random assignment decides, stratified on the first tag of each case, `tags[0]`. Once the baseline has run, compare the average score of the two groups; a gap larger than noise means drawing again before the first hillclimb round (the first cycle of eval-guided changes). Following these steps keeps the train/test split within a single population.